**Reinstalling rarely resets the approval limit**

Tomasz administers Claude Enterprise for a freight company. A friend's newly onboarded firm lets staff send calendar invitations through Claude without prompts, so he plans to remove the Microsoft 365 connector and add it back.

That usually won't work. On Team and Enterprise plans, users can't choose Always allow for 11 Outlook, Calendar, and Teams tools unless an admin has set them that way on or after November 9, 2026. Organizations that added the connector for the first time after that date are exempt, unless they have enabled HIPAA. Their admins set each tool to Always allow, Always ask, or Blocked, and once a tool is on Always allow, each user can choose it. Removing and re-adding usually keeps the original install date.

If Tomasz sees a notice about these tools, he can set them to Always allow now instead.